**Honk's connections to Fleetshift and Backstage**

Honk, the background coding agent that Spotify built on the Agent SDK, was plugged into two of the company's systems. One is Fleetshift, Spotify's migration platform. The other is Backstage, its software catalog. Niklas Gustavsson, Spotify's Chief Architect & VP of Engineering, covered both integrations in his Code with Claude session in London.